Leaving `environment_id` out of a Claude Tag resource normally makes Terraform clear it. On a channel or workspace that stores a restricted runner pool, the clearing isn't allowed, and neither is swapping in a different ID. The apply fails for that resource as a whole, so its other edits aren't saved either. First applies and `settings = {}` get no exemption. In the Claude Tag API, which is in beta for Claude Enterprise organizations only, this failure is reported as `runner_pool_restricted`.